Debugging a failed test or looking into a build from Claude can draw on tools named `getFailureLogs`, `fetchRCA`, `fetchAutomationScreenshots`, `fetchSelfHealedSelectors` and `fetchBuildInsights`, along with `listBuildId` and `getBuildId` for build IDs. These appear, together with a tool called `help-asset-upload`, in the tools list of the BrowserStack plugin on the Claude marketplace.